No follow-up prompting is needed to keep an outcome-oriented session moving in Claude Managed Agents, a beta feature. Once the outcome (the target result and the rubric used to grade it) is defined, the agent iterates unaided and stops when it succeeds or has no iterations left. A developer who does want to steer the work partway through can do so by sending `user.message` events to the session.